Someone who agrees to collect a royalty from recipients for further conveying a GPL Program can honor both that agreement and the License only by not conveying the Program at all. The example illustrates a wider rule: contradictory conditions imposed by court order, agreement or otherwise give no excuse from the License's conditions, and a work that cannot be conveyed while satisfying both sets of obligations may not be conveyed. The rule is section 12, "No Surrender of Others' Freedom," of the GNU General Public License v3.0, which anthropics/skills includes in THIRD_PARTY_NOTICES.md for FFmpeg 7.0.2.